`video-search` is the skill in the VideoDB plugin for Claude that finds a moment in a video or answers a question about it. It searches inside a video, a library or a meeting recording, for requests such as "find where they talk about pricing". The matching command takes a YouTube link, a URL or an m- id (an identifier with the `m-` prefix), followed by the thing to look for or a question:

```
/videodb:find <YouTube link, URL or m- id> <what to look for, or a question>
```